Moody's Credit MCP is presented on the Claude marketplace with six named uses. In the order the listing gives them, they are Credit Analysis, Risk Management, Relationship Management, Ratings Advisory, Investment Research and Market Analysis. Each use comes with a one-line description; Credit Analysis, for example, covers assessing creditworthiness and comparing risk across issuers and instruments.